**I'm new to this. I `cd` into my project and want the Claude Desktop app to open on that folder. Must I start Claude Code in the terminal first?**

You can skip that step. Run this in your shell from the project directory:

```bash
claude --desktop
```

Claude Desktop opens on the current directory, and no terminal session starts. The `--desktop` flag needs Claude Code v2.1.285 or later.

The flag also has the same requirements as `/desktop`, the command that moves a running CLI session into the app. That means macOS, Windows, or Linux outside WSL, with higher minimum versions for ARM64 Windows (v2.1.334), Linux (v2.1.335 plus a graphical desktop), and Console or API key sign-ins. It isn't available on a third-party provider or in a Claude apps gateway session.